**Do I only verify the score when something feels off?**

*My habit is to hand-check an eval number if it surprises me and otherwise move on. Is that enough when iterating on a Claude API app?*

Relying on a hunch makes the catch a matter of luck. In `/claude-api hillclimb`, the manual cross-check is a planned step: you recompute the headline score from the per-instance values in `results.jsonl` whether or not anything looks strange. The workflow also sets a default for unusually good news. A number that seems too good to be true counts as a measurement bug until the manual cross-check says otherwise. Aggregation errors such as mean versus sum are the reason, because they produce results that look just like a real breakthrough.